`Access-Control-Allow-Origin` and `Access-Control-Allow-Headers` are the CORS response headers that a custom OpenTelemetry collector endpoint must return for Claude for M365. On the `OPTIONS` preflight, the first must cover `https://pivot.claude.ai`, and the second must cover `Content-Type` plus any headers you configure for the export, such as `Authorization`. The `POST` response must carry the same `Access-Control-Allow-Origin` header. A preflight answer for an export configured with an `Authorization` header includes:

```
Access-Control-Allow-Origin: https://pivot.claude.ai
Access-Control-Allow-Headers: Content-Type, Authorization
```